# Stream spans such as `anthropic.sessions.events.stream`

`anthropic.sessions.events.stream` is an example of an OpenTelemetry span for a stream that never completes. The Anthropic SDK's span for such a stream has an unset status, or `ERROR` if the stream fails. More generally, a stream's span lasts until the stream ends. If the application closes the stream before the Claude API does, the status is unset. If the Claude API closes the stream without a failure, the API's span is `OK`.